**Exit codes and error streams of `claude -p`**

`claude -p`, the non-interactive form of Claude Code, reports its outcome through the exit code: 0 for success and a non-zero value when the run fails. Error text can appear in two places. An invalid flag goes to stderr, and it is reported before the run starts. Certain failures that occur inside the run, missing authentication being one, are printed as the result on stdout.